**My manager wants a dashboard of quiz scores and who studied this week in Claude Academy. I figured `updated_at` gives me "last active". Will that work?**

It won't. An enrollment's `updated_at` stays the same while a member works through lessons, unless the status changes. Someone who studies daily in an `in_progress` course can show an old timestamp, so don't measure activity with it. The caveat applies under the SDK names too: `UpdatedAt` in C# and Go, `updatedAt()` in Java and `updatedAt` in PHP.

Scores aren't available from enrollments either. The records that the Admin API returns omit scores, quiz attempts, time spent and progress through a course's lessons. A dashboard built on them can show who enrolled, each enrollment's status, completion dates where known, and badges.